**Unattended Managed Agents runs and paused tool calls**

A session in the Claude Managed Agents beta (`managed-agents-2026-04-01`) may pause on a tool call while nobody is watching. Ordinarily a person makes the choice, or the application applies a rule of its own. With the run unattended, the correct reply is a refusal: a `user.tool_confirmation` event POSTed to `/v1/sessions/$SESSION_ID/events`, naming the paused event's `id` and carrying `"result": "deny"`.

```json
{"events": [{"type": "user.tool_confirmation", "tool_use_id": "sevt_abc123", "result": "deny"}]}
```